**Q: Great news, our feature is on the MCP roadmap! So it's locked in for the next spec release, right?**

No. Under SEP-3398, the Model Context Protocol (MCP) release cycle proposal accepted on 2026-10-14, a place on the roadmap establishes review priority. It guarantees neither acceptance nor inclusion in any particular release.

The roadmap comes out of the planning phase. The Core Maintainers propose it, collect feedback from maintainers and Working Groups, and publish priorities for a horizon of six to twelve months. Planning also identifies dependencies across Working Groups and SDKs. Your proposal still needs a formal acceptance decision, which roadmap status does not supply.